**Starting voice mode on iOS and Android**

Voice mode, the feature for spoken conversations with Claude, starts in four steps on mobile (iOS and Android):

1. Open the Claude app on the device.
2. Tap the voice mode icon in the text input field. It is the sound wave symbol next to the microphone icon.
3. Choose a voice.
4. Start speaking to begin the conversation.